Euromonitor Passport is a connector listed among the plugins in the Claude marketplace. It brings the global market intelligence of Euromonitor International into Claude, so that market questions can be answered from Passport's data and analysis. The listing carries the tagline "Global market intelligence from Euromonitor Passport" and describes that intelligence as trusted.